**Q: Is an interrupted Claude stream a total loss? A timeout cut off a Claude Opus 4.5 response about three quarters of the way through, and I assumed starting over was my only option.**

Starting over is usually unnecessary. With Claude 4.5 models and earlier, a Messages API stream that was cut short by a timeout, a network problem or some other error can be picked up at the point where it stopped. The gain is that the entire response is not processed a second time.

Recovery has limits. Tool use blocks and thinking blocks cannot be partially recovered, so you resume from the most recent text block. A stream that uses structured outputs or strict tools should not be continued at all: throw away the partial output and send the request again. Claude 4.6 and later models can also resume, but they build the follow-up request differently.